A developer writing an order-status bot for a bakery ends a Go tool handler with `return "Your cake is ready", nil`, and the build fails with a type mismatch. The answer is only a sentence, so returning a string seemed reasonable.

Handlers for the Anthropic Go SDK's tool runner (beta, in the `toolrunner` package) return `anthropic.BetaToolResultBlockParamContentUnion` and an error. Text goes into that union through its `OfText` field, which takes a pointer to an `anthropic.BetaTextBlockParam`:

```go
func(ctx context.Context, input OrderInput) (anthropic.BetaToolResultBlockParamContentUnion, error) {
    return anthropic.BetaToolResultBlockParamContentUnion{
        OfText: &anthropic.BetaTextBlockParam{
            Text: fmt.Sprintf("Order %s is ready for pickup", input.OrderID),
        },
    }, nil
}
```

`OrderInput` is the bakery's own struct with an `OrderID` string field. The `&` matters because `OfText` expects a pointer, and the trailing `nil` fills the error position for a successful call.